**Can the per-user Claude analytics be sorted by something more useful than email, say Claude Code commits?**

Yes. `order_by` on the beta List User Activity endpoint (Claude Enterprise, `read:analytics` key) defaults to `email_address`, but it also accepts `web_search_count`, `last_activity_date` (only with `starting_date`) and selected metrics. Those sit under `chat_metrics`, `claude_code_metrics.core_metrics`, `cowork_metrics`, `design_metrics`, `office_metrics` (excel, outlook, powerpoint, word) and `chat_cowork_unified_metrics` (only where Chat and Cowork unified is available).

```
GET /v1/organizations/analytics/users?date=2026-03-02&order_by=claude_code_metrics.core_metrics.commit_count
```

`chat_metrics.message_count` is another valid choice. Not every returned metric is sortable, and an unsupported value returns a 400.